**Q: I turned a plugin off in `~/.claude/settings.json`, which I thought always had the final say for my machine. Claude Code loads it anyway. Is this a bug?**

Your user settings file doesn't always win. Claude Code reads several settings sources, and a plugin you disabled in `~/.claude/settings.json` still loads when another source re-enables it. One example is your organization's managed settings, the policy that administrators deliver to every machine. Their `enabledPlugins` key names the plugins to install and enable, and a managed entry there can force-enable a plugin that you switched off.

To see which source did it, run `/plugin` or `claude plugin list`. Each shows `Disabled in ~/.claude/settings.json but still loads` along with the settings source responsible.